# Architecture decision record: enforcing prompt policy with Inference hooks

**Status:** accepted

**Context.** Our Claude Enterprise organization wants a single point where requests to Claude can be allowed or refused. Members reach Claude through several products and on many devices, and we do not want to maintain software on each device.

**Decision.** We adopt Inference hooks. With this feature, Anthropic sends governed prompts to an AI security server and waits for an allow or deny verdict before Claude acts. Tool calls are sent as well when the **Validate tool calls** setting is on, and a beta capability adds the details of some uploaded files. The AI security server is an HTTPS service that either we or a security vendor may operate; our developers will build the part that evaluates each request.

**Reasons.** The check takes place on Anthropic's servers, after a request has left the client and before the model runs. User devices need no installation or deployment, and each governed request gets the same treatment whichever Claude product in the organization sent it.

**Consequences.**

- We must expose an endpoint that accepts an HTTPS `POST` from Anthropic. The body of that request carries the conversation transcript.
- Anthropic signs requests according to the Standard Webhooks specification only after we generate our signing secret. From then on, the server can verify that a request came from Anthropic.
- Configuration needs the `organization:manage` permission in claude.ai. Owner and Primary owner are the only roles that hold it, so developers must ask one of those people to make changes.
- The design depends on our being a Claude Enterprise organization, because Inference hooks are available to no other kind.